**tres-wallets-upload: invalid address format**

The tres-wallets-upload skill from the TRES Finance plugin for Claude Code validates wallets and shows a preview before anything is created in Tres Finance. If a wallet's address format is invalid, the skill tells Claude to mark that wallet as an error in the preview. The user must then fix the row or remove it before upload.